Removing a version from Jira Cloud should not be done with a `DELETE` request to `/rest/api/3/version/{id}`, because that method is deprecated. The replacement is a `POST` to `/rest/api/3/version/{id}/removeAndSwap`. To learn how many issues relate to a version, counted by `fixVersion` and by `affectedVersion`, a client calls `GET /rest/api/3/version/{id}/relatedIssueCounts`. Both points come from the Jira API reference in the jira-api skill of Anthropic's claude-tag-plugins repository.

```
DELETE /rest/api/3/version/{id}                 # deprecated
POST   /rest/api/3/version/{id}/removeAndSwap   # replacement
```